**Which fonts fit which frontend style**

For an editorial look, the suggested fonts are Playfair Display, Crimson Pro and Fraunces. A startup look draws on Clash Display, Satoshi and Cabinet Grotesk, while a technical one uses the IBM Plex family or Source Sans 3. JetBrains Mono, Fira Code and Space Grotesk carry a code aesthetic, and Bricolage Grotesque, Obviously and Newsreader are grouped as distinctive. These five groupings are given to Claude as system-prompt guidance in the Claude Cookbook frontend aesthetics guide (October 21, 2025), in its typography-only prompt.